# Design note: why proxy variables cannot guarantee egress in Claude Desktop on 3P

**Question.** Can the proxy configuration of Claude Desktop on 3P alone ensure that a device's traffic leaves only through the corporate proxy?

**Finding.** It cannot. A proxy setting is routing, not enforcement, and any process on the device can still connect directly when the network permits it. Much of the routing rests on environment variables that a program is free to ignore or may never receive.

- **Hooks and other launched programs.** The agent, meaning the Claude Code engine behind sessions, hands `HTTPS_PROXY`, `HTTP_PROXY` and `NO_PROXY` to programs it starts on the device. One that doesn't honor them goes direct if the network allows it.
- **The sandboxed shell with `*`.** The shell where task commands execute has a network filter that is active when `allowedEgressHosts` holds a list of hosts, and a program ignoring proxy variables has no route around it. Once the list contains `*`, the filter is off and commands connect for themselves. On macOS and Windows the three variables are then their only proxy setting.
- **Marketplace credential helpers.** A plugin marketplace's `credentialHelper` script normally receives `HTTPS_PROXY` and `HTTP_PROXY` for the marketplace's host, empty for a direct connection, unless the environment that starts Claude Desktop already sets proxy variables. With a proxy set, `NO_PROXY` lists `localhost`, `127.0.0.1` and `::1`. The script gets no proxy variables when that host's proxies are all SOCKS or when Claude Desktop can't resolve a proxy.
- **PAC failures.** On an open network, a PAC (proxy auto-configuration) script that is misconfigured or unreachable can quietly produce direct connections.

**Decision.** Where a guarantee is needed, block direct egress at the firewall or secure web gateway and allow only the proxy.